**Recording tolerances and quantities as stated: the claude-for-manufacturing intake form**

In Anthropic's claude-for-manufacturing plugin, the intake form contract (version 7) defines what the `customer-inquiry-intake` skill extracts from a request for quote (RFQ) and hands to the `quote-build` skill. Its rules for tolerances and quantities share one principle: the form keeps what the customer's package states and does not replace it with a derived number.

Each entry in a line item's `specs` list carries a `reading_basis` that records how the value reached the form. `printed_callout` means the value is printed against the feature on the drawing. `general_note` means the drawing's general tolerance note was applied to the feature. `from_text` means the RFQ text or a written spec states it, not a drawing. `unreadable_flagged` means the value is present but not legible.

Applying a general note counts as reading, not inferring, and the entry's `source_ref` (its pointer back to where the value came from) has to cite both the note and the feature. An illegible value is handled differently: `nominal` and `tolerance` remain null and the line goes to a human for review. No fifth value exists for a tolerance worked out from the feature type or from typical practice, since the contract forbids that entirely.

Quantities follow the same discipline. A quantity stated as a range or with price breaks is captured as a list of objects and is never averaged:

```yaml
quantities:
  - qty: 100
    uom: each
  - qty: 500
    uom: each
  - qty: 1000
    uom: each
```

The contract's reasoning is that setup cost amortizes across quantity, so the breaks are the whole reason unit price falls with volume. An average would destroy the very thing `quote-build` exists to compute.